**Asking Claude Tag what it can access**

One question lists what Claude Tag can reach from the channel you are in:

```
@Claude what can you access from this channel?
```

Claude answers with a list of the tools and data sources available to it there. You can then pick one from the list and have Claude fetch an item from it.